An engineer at a machine shop has an in-house routine for exporting drawings from a Windows design program, with steps that no general-purpose tool was written for. She worries that a ready-made automation plugin will cover most of the job and leave her stuck on the unusual part.

Windows-MCP, an open-source MCP server that connects AI agents to the Windows operating system, is presented as open to this kind of change. Its listing in the Claude marketplace calls it "Customizable & Extendable" and says that users can "easily adapt or extend tools to suit custom automation workflows or AI integrations." By the listing's account, the engineer has two options for her export routine: she can adapt an existing Windows-MCP tool to fit it, or she can extend the tools to cover the missing step.